`Claude PR Steward: I've stopped watching this pull request because this repository has reached its monthly spend limit` is the comment that Claude Code's PR Steward leaves on a GitHub pull request when it runs in a self-hosted environment and its spend hits the repository's monthly limit. Ask an Owner of your Claude organization to raise the limit, or wait until the first of the month (UTC). Afterward, follow the comment's instructions to start PR Steward again.